A variable left over in your shell can defeat the `.env` setting that loads the egress gateway (`cma-egress`, the proxy between sandboxes and the internet) for self-hosted Claude Managed Agents on Docker Compose. The shell's copy takes priority, so remove it before you run `docker compose up --build -d`. The `.env` file next to `docker-compose.yml` then decides which files load: the main file, the gateway's file, and any other Compose file that you add to the line. The variable in question is `COMPOSE_FILE`:

```
COMPOSE_FILE=docker-compose.yml:docker-compose.egress.yml
```